`bedrock-mantle:CallWithBearerToken` is not enough by itself to call Claude in Amazon Bedrock with a bearer token (an Amazon Bedrock API key). The IAM identity whose permissions the token carries must also hold `bedrock-mantle:CreateInference`. The requirement is identical for short-term and long-term tokens. For a short-term token that identity is the one that generated it, and for a long-term token it is the IAM user the token belongs to.